**Our app has a "longer answer" button that resends the same Claude request with a higher token limit. If I bump the limit in Java, will my shared default request change for everybody else?**

No. Request and response objects in the Anthropic Java SDK are immutable and have no setters. Most of their classes come with a builder and a `toBuilder()` method, which converts a finished object back into a builder so that you can produce a modified copy:

```java
MessageCreateParams defaults = MessageCreateParams.builder()
    .maxTokens(1024L)
    .addUserMessage("Summarize the French Revolution")
    .model(Model.CLAUDE_OPUS_5_6)
    .build();

MessageCreateParams longer = defaults.toBuilder()
    .maxTokens(2048L)
    .build();
```

Here `longer` asks for 2048 tokens and `defaults` still holds 1024, because changes to a builder never reach an object that was already built. Unions and enum-like classes are the exception: they have no builder and no `toBuilder()`.